A history filter that strips blocks with no text is a mistake in a Claude Messages API tool loop on Claude Opus 5.6 (`claude-opus-5-6`). The response's `thinking` blocks can look blank, yet they have to go back to the API as they came. The blank field reflects the default on Claude Mythos Preview and on Claude 4.7 and later models. That default is `"omitted"`, one of the values of `display`, the field in the `thinking` parameter that sets what each `thinking` block returns.